`~~project tracker` is the placeholder for the Project tracker category in the Engineering plugin of Anthropic's knowledge-work-plugins repository, standing for whichever tracking tool the user connects. The plugin includes three MCP servers in this category: Linear, Asana and Atlassian (Jira/Confluence). Its CONNECTORS.md file also names Shortcut and ClickUp as other options, which are alternatives rather than included servers.